**My system prompt and message history are identical between turns. Only the effort setting differs. How could that possibly cause a cache miss on the Claude Messages API?**

The text you send is unchanged, but on the Messages API the top-level effort shapes the rendered prompt. Change it mid-conversation and the rendered prompt can differ even though your own content did not, which can invalidate all or part of the prompt cache. So an effort switch belongs on your list of suspects when cache reads drop, next to edits to the prefix.

This explanation applies to the top-level setting. The per-message form of effort keeps the cache on the models and `thinking` settings that accept it.